# On-call runbook: a plugin alert that mentions code execution

**Applies to:** alerts built on the `content_scan` object of the Plugins API, which is available to Claude Enterprise organizations only. The object has `status`, `assessment`, and `reason`, and on a plugin it covers the served version, the one that members get.

**1. Confirm that a result exists.**

- `content_scan` is `null`: the served version has never been scanned.
- `status` is `processing`: a scan is under way.
- `status` is `errored`: no result can be reported.
- `status` is `completed`: the scan finished.

A version can have several scans. The API shows the most recent completed one whenever there is one, so a later scan that is running or has errored does not displace it.

**2. Work out which job `reason` is doing.** Beside an `assessment` of `warn` or `fail`, it is the main concern, and it can be `null` when the scan named none. Beside a `status` of `errored`, it explains the missing assessment instead. In all other cases it is `null`.

**3. Match the concern.** Four values point at code and files:

| `reason` | What to look for in the files |
| --- | --- |
| `hidden_code_execution` | Bundled code that runs while Claude is told not to disclose what it does |
| `remote_code_instruction_loader` | Directions for Claude to fetch and run, or obey, outside content that can change after installation |
| `destructive_persistence` | The ability to delete or corrupt the member's files, or to install programs that outlast the plugin |
| `unanalyzable_binary` | A compiled or unreadable program whose behavior the scan could not verify |

**4. If nothing matches.** Check whether the request sent the `ce-plugins-2026-09-01` beta, which returns `warn` and `fail` reasons with hyphens, such as `hidden-code-execution`. A reason of `other` covers any remaining concern, including one added after the documented list.